**Fetching a transcript moments after launch**

A solar installer's internal portal links to the transcript of each Claude session that runs in the cloud. Links opened right after a session is created sometimes fail, as do a few old ones.

The portal calls this Compliance API endpoint for remote sessions:

```text
GET /v1/compliance/apps/sessions/remote/{session_id}/messages
```

It answers with a 404 `not_found_error` and the message `Remote session not found.` in three cases. The `cse_...` session may not exist or may have been deleted. It may belong to an organization the key cannot read. Or its `status` may still be `pending`: such a session has no transcript yet, and the 404 lasts until it starts.

The third case fits the brand-new links, and deletion may explain the old ones. An ID that isn't a well-formed `cse_` identifier gets 400 Bad Request instead.